**Reaching a self-hosted Agent Proxy from the runner**

A Claude Code self-hosted runner (public beta, Team and Enterprise plans) that works behind a self-hosted Agent Proxy should have a direct path to it and no proxy-authorization flag. The flags to leave out are `--proxy-authorization-command` and `--proxy-authorization-file`, which from v2.1.238 supply a `Proxy-Authorization` header for corporate egress proxies. Leaving one in place blocks startup, because the runner rejects either flag whenever `--agent-proxy-url` or the matching environment variable is also set.